**Investigating several independent areas at once**

When questions don't depend on one another, Claude Code can pursue them at the same time and have Claude combine the answers afterward. A request such as "Research the authentication, database, and API modules in parallel using separate subagents" sets this up, with one worker per area. Watch two expenses: every worker uses tokens of its own during its run, and a large number of detailed reports flowing back can take up a significant share of the main conversation's context. This is the parallel research pattern for subagents.